**I'm giving a tagging bot a write-only Admin API key so it can set Claude project tags without learning the other tags on a project. Will that hide them?**

It won't. An Admin API key whose only scope is `write:project_tags` still sees a project's tags. The reason is the response: every request that sets or removes project tags returns all of that project's tags, including the ones the request didn't touch.

So when your bot calls Update Project Tags (`POST /projects/{claude_project_id}/tags`, under `https://api.anthropic.com/v1/organizations/apps`), it gets the project's full set back. Treat the write scope as one that also reveals tags. These endpoints are part of the Claude Admin API's beta for project tags.